**Who built and edited Anthropic's buying agent**

The initial version of Anthropic's buying agent was built on Claude Managed Agents by one engineer in just a few weeks, according to Carl Johnson, a sales development leader at Anthropic. Responsibility was split between technical and non-technical contributors. Engineering owned the code, while sales and content leads reviewed and edited the system prompt directly in the Console. Changes went to a staging agent first, which meant that anyone could try a tweak before it reached customers.